**Q: I'm building a chat app on the Claude Agent SDK and want a "past conversations" sidebar. Do I need to write my own parser for whatever files it saves?**

No. The Claude Agent SDK writes every conversation to a JSONL transcript on disk, and it also ships session management functions that read those transcripts back and organize them for you. You call those functions and render what they return, so there is no transcript parser to write and no need to walk `~/.claude/projects/` by hand. In Python, for example, `list_sessions()` from `claude_agent_sdk` returns the metadata for a project's sessions. These functions are available in `claude-agent-sdk` v0.1.51 and later.